The low-effort run for a meeting-summary product on the Claude API missed the quality floor by a hair, less than scores normally vary between repeats. Its developer is ready to move on to medium effort.

In an eval-driven cost search over Claude model tiers and effort levels, a fail sends the walk one cell right, to higher effort on the same tier. If the fail was bad luck, that extra step is its consequence, which makes a false fail cheaper than a false pass, where a lucky result prunes the true winner.

Near misses are still checked. A fail inside the noise bar of the floor, the band of run-to-run variation, gets re-tested before the walk steps right on its account. The developer reruns the same model at low effort first and moves to medium only if the fail holds.